**Q: Our company hosts its own GitLab. Can Claude Code's `/ship` command work with it, or only with the public sites?**

It can. `/ship`, which opens and reviews a pull request, and `/steward`, which skips the review on an open one, can both connect to your company's own GitLab or Bitbucket Data Center server. Hosts other than GitHub need Claude Code v2.1.348 or later.

The connection doesn't work with a Claude API key, a cloud provider, a Claude apps gateway, or a HIPAA-ready organization. Connect only a server that you trust, because both commands send your saved password or token to its web API.

GitHub Enterprise uses a different setup. Sign in with the GitHub CLI 2.63 or later:

```bash
gh auth login --hostname <host>
```